The `src/` folder of a Node/TypeScript MCP (Model Context Protocol) server holds three files and three subfolders in the layout given by Anthropic's mcp-builder guide for v1 of the TypeScript SDK. The files are the entry point, the type definitions and the shared constants. The subfolders contain tool implementations, API clients with shared utilities, and Zod validation schemas.

```
src/
├── index.ts          # Main entry point with McpServer initialization
├── types.ts          # TypeScript type definitions and interfaces
├── tools/            # Tool implementations (one file per domain)
├── services/         # API clients and shared utilities
├── schemas/          # Zod validation schemas
└── constants.ts      # Shared constants (API_URL, CHARACTER_LIMIT, etc.)
```